A university lab runs three agents on the Python Claude Agent SDK: a script fixer, a plain question-answering bot and a general coding helper. The bot's prompt begs Claude not to touch files, and the lab manager wants each agent's toolset fixed in configuration instead.

The `tools` option in `ClaudeAgentOptions` controls the base set of available tools. Version 0.1.12 of the Python SDK added it, matching the TypeScript SDK, with three modes:

```python
fixer = ClaudeAgentOptions(tools=["Read", "Edit", "Bash"])
bot = ClaudeAgentOptions(tools=[])
helper = ClaudeAgentOptions(tools={"type": "preset", "preset": "claude_code"})
```

An array of names specifies which tools are available. The empty array `[]` disables all built-in tools, which suits the bot. The preset object selects the default Claude Code toolset for the general helper.